**When a big setback lands, I tend to jump straight into fixing it. What habits does Anthropic's Bio-Research plugin recommend?**

The plugin's Adversity Response Planning skill would have you wait: its crisis protocol is to take 2 days to think before acting when a major setback hits. That protocol is one of four Resilience Rituals in the Adversity Playbook, the skill's output document. A weekly check-in reviews what went wrong and what was learned. A monthly ensemble review updates the family of possible projects. Growth tracking documents the skills developed through adversity.